**The Reports reference in the Zoom plugin's rest-api skill**

The GitHub repository anthropics/knowledge-work-plugins contains a partner-built Zoom plugin, a Claude plugin for planning, building and debugging Zoom integrations. One of its skills, rest-api, includes a Reports reference at `skills/rest-api/references/reports.md`. That file documents the Zoom REST API endpoints used to access meeting statistics, usage reports and analytics data. All five endpoints it lists are `GET` requests whose paths begin with `/report/`.

Two of the five endpoints take no identifier in their path. The first is the Daily Usage Report:

```bash
GET /report/daily
```

This request has two query parameters, `year` and `month`, and the Reports reference marks both as required. The second is the Active/Inactive Host Report:

```bash
GET /report/users
```

The name of this report and its path differ: the report is named for hosts, while the path ends in `users`. The other three endpoints each concern a single meeting or webinar and carry its identifier in the path.

A scope is a permission that an app needs in order to call an API. For viewing reports through the Zoom REST API, the Reports reference gives one required scope, `report:read`, which it describes as "View reports". The file also links to Zoom's own API reference at https://developers.zoom.us/docs/api/rest/reference/zoom-api/methods/#tag/Reports.